A developer building a travel-itinerary planner logs the first notification his server receives about an agent session. He expected the whole session record and finds hardly anything, so his handler fails while reading fields that are absent.

This is how webhooks in Claude Managed Agents (beta) are designed. A webhook event returns the event `type` and `id`, and it does not include the full object. The handler should read those two values and then fetch the object directly with a `GET` call. For a `session.status_idled` event, that means retrieving the session and reading its details from the response.

There are two reasons for the design. A retried delivery cannot hand over stale data, because the object is fetched when the event is handled. Every delivery also stays small.